**Q: I'm new to OAuth. After a customer approves my app for Claude's Linked billing, can I queue the code and trade it in with a nightly job?**

No. The authorization code in Linked billing, a beta feature of Claude Platform OAuth, lasts only 5 minutes, so your back end should exchange it as soon as the callback passes its checks.

Three things go with the code. One is the PKCE code verifier, the random secret you created when the approval started, which proves your back end began it. Another is the redirect URI that you put in the pushed authorization request, the call that passed the approval's details to `auth.claude.com`. The last is a client assertion. An expired code makes the exchange return `invalid_grant`.